The `zoom-meeting-sdk-web-component-view` skill, found in the partner-built Zoom plugin in Anthropic's knowledge-work-plugins repository, describes itself as "the correct web skill for a **custom UI around a real Zoom meeting**." It also gives Claude a routing rule about a different Zoom product, the Video SDK: "Do not route to Video SDK unless the user is building a non-meeting custom session product."